When processing needs to know where a piece of text sits on a PDF page and how large it is, four values describe it: x, y, width and height. In pdfjs-dist, Mozilla's PDF.js library, they are found on the items returned by `page.getTextContent()`. Width and height are plain properties, `item.width` and `item.height`. The coordinates are at indexes 4 (x) and 5 (y) of the item's transform array, as the REFERENCE.md of the pdf skill in anthropics/skills shows.

```javascript
const { items } = await page.getTextContent();
items.forEach(item => {
    console.log(item.transform[4], item.transform[5], item.width, item.height);
});
```